Snowplow routes in a county are reassigned by a dispatch agent that hands some work to subagents. The MCP gateway in front of the routing tools allows the dispatch agent, yet calls from the subagents are refused, and the developer isn't sure what to key permissions on.

On self-hosted Claude Managed Agents, the server can sign a short-lived token that names the agent behind each MCP call. Its `agent_id` claim holds the agent's ID in the API, a value like `agent_011CYm1BLqPXpQRk5khsSXrs`. The gateway should base each agent's access rules on that claim and accept a request only if a rule allows the ID.

That explains the refusals. Subagents need rules for their own IDs, so the developer adds a rule for each subagent that should reach the routing tools.